**Sending an explicit null to uncap a session in typed SDKs**

Uncapping a Claude Managed Agents (beta) session means putting a null budget into the session update, a step that can't be reversed for that session. A PHP developer passes it as an extra body parameter, `requestOptions: ['extraBodyParams' => ['budget' => null]]`. In Rust the builder call is `.budget(Nullable::Null)`, and in Java it is `.budget(Optional.empty())`. Go code sets the field as `Budget: param.NullStruct[anthropic.BetaManagedAgentsBudgetLimitParam]()`. All four correspond to the JSON `"budget": null`.